A freelance web developer is building a directory page for a veterinary clinic whose staff use Zoom Phone. The receptionists only want to click a pet owner's entry and start a call or a text message from there.

According to the `build-zoom-phone-integration` skill in the partner-built Zoom plugin (in Anthropic's knowledge-work-plugins repository), click-to-dial or SMS launch from an external UI is done with URI schemes. The skill names two:

```
zoomphonecall://
zoomphonesms://
```

The directory page is an external UI, so this rule in the skill's routing guardrail matches the job. The guardrail points to other approaches for other needs: Smart Embed for embedded softphone behavior in a web app, and the Phone REST API with webhooks for call records, analytics or automation.